Claude SMB Tour registrants were asked by Anthropic what they wanted AI to do for their small businesses. About two-thirds of the requests concerned running the business and a third concerned growing it, Lina Ochman reported on September 10, 2026. Reporting was the single most common use case outside of marketing work, as in pulling numbers from three systems into the Monday report.